**`CLAUDE_CODE_MAX_CONCURRENT_SUBAGENTS`**

`CLAUDE_CODE_MAX_CONCURRENT_SUBAGENTS` overrides the cap on how many subagents can run at the same time in the Claude Agent SDK for TypeScript. The cap arrived in version 0.3.217 with a default of 20. It governs concurrency, and it is a separate control from `CLAUDE_CODE_MAX_SUBAGENT_SPAWN_DEPTH`, which the same release named as the way to allow subagents to nest more deeply.